Between 8x and 15x EBITDA (earnings before interest, taxes, depreciation and amortization) is the typical range for the multiple applied at the end of a discounted cash flow forecast. The number is taken from precedent transactions or from the trading multiples of industry comparables, and multiplying it by final-year EBITDA yields the terminal value. DCF Model Builder, the `dcf-model` skill in the model-builder plugin of anthropics/financial-services, calls this the exit multiple method and lists it as the alternative to perpetuity growth.